Being stuck on an unlisted network doesn't have to mean waiting for help, as long as the checkbox that allows settings access from any IP address is selected. A Claude Platform admin, or a Claude Enterprise owner or primary owner, can then either disable the IP allowlist (beta) or add the present address with **Add it**, followed by **Save** and a confirmation. Allow up to 15 minutes for access to come back. The settings are on the Security page (Organization and access in claude.ai), also reachable from the Claude Console or Claude in a browser by clicking **Open IP allowlist**.